Claude Platform on AWS exposes the beta Create User Profile endpoint at a regional URL, where `$AWS_REGION` stands for the AWS region. A POST there registers one of a platform's end customers. The JSON body, with `external_user_details`, `metadata` and `name`, is identical to the one used on the direct Claude API, and so is the `anthropic-version: 2026-10-21` header.

```
https://aws-external-anthropic.$AWS_REGION.api.aws/v1/user_profiles
```